**Receipts (Claude Code plugin)**

Receipts is a plugin in Anthropic's `claude-plugins-official` marketplace for Claude Code. It generates a personal impact report, which it calls "receipts", from the user's own session transcripts. The plugin is intended for one particular conversation: the one in which someone asks what all this Claude Code usage is actually buying. Because it is built from the user's own transcripts, the report describes that person's work.